# Troubleshooting: a remote MCP server returns 401 although the token variable is set

**Symptom.** In Claude Code, a remote Model Context Protocol (MCP) server shows an ✘ in `/mcp`, where a connected server shows a checkmark. The failure detail gives the HTTP status that the server returned, here `401`. The entry's header reads:

```json
"headers": { "Authorization": "Bearer ${ANTHROPIC_AUTH_TOKEN}" }
```

**Cause.** The token never left your machine. Claude Code treats a set of credential variables as empty wherever they appear in a remote server's `url` or `headers`, which stops a project's `.mcp.json` or a plugin from sending your Claude Code or cloud provider credentials to a server of its choosing. The server therefore received `Bearer ` with nothing after it and rejected the request, usually with a `401`, which Claude Code reports as a failed connection. Setting the variable changes nothing, and a `:-default` fallback on such a name is ignored.

**Confirm it.** When the referenced variable is one you have set, Claude Code names it in a debug-log line. Start a session with:

```bash
claude --debug-file /tmp/claude-debug.log
```

Then search `/tmp/claude-debug.log` for `never expanded toward a remote server`.

**Fix.** If you do intend this server to receive the credential, copy it into a variable with a name of your own:

```bash
export MY_SERVER_TOKEN="$ANTHROPIC_AUTH_TOKEN"
```

Change the header to `Bearer ${MY_SERVER_TOKEN}`.

**Another cause to check.** A successful `claude mcp add` proves nothing about the token. The command saves the configuration without validating credentials, so a placeholder left in a header is accepted at that point and only fails when Claude Code connects. That case also shows an ✘ with the returned status, such as a 401.